`set` and `delete` on `client.beta.organization.connectorRequestBlocks` are the beta methods in the Anthropic TypeScript SDK that put a connector request block in place and take it away. Each accepts a `directoryConnectorID` first and a parameters object second, and both address /v1/organizations/connector_request_blocks/{directory_connector_id}. `set` sends a POST and returns a `BetaConnectorRequestBlock`, while `delete` sends a DELETE and returns a `BetaDeletedConnectorRequestBlock`. In the example, `client` is an SDK client.

```ts
const block = await client.beta.organization.connectorRequestBlocks.set(
  directoryConnectorID,
  { ...params },
);
const deleted = await client.beta.organization.connectorRequestBlocks.delete(
  directoryConnectorID,
  { ...params },
);
```